Set `jwt.token_ttl` to `3600` seconds or less on any Idira Secure Workload Access (SWA) trust domain that you federate to the Claude API. The setting belongs to the trust domain and concerns the lifetime of JWT-SVIDs, the JSON Web Tokens that carry a workload's SPIFFE ID. Workload Identity Federation exchanges these tokens for Anthropic access tokens, and Anthropic's default is to reject any JWT-SVID that lasts longer than 3600 seconds.